**Q: Our architecture review wants beta components flagged. Which cloud platform clients in the Anthropic PHP SDK fall under that, and do they pull in anything extra?**

Flag two, and note an additional package for each:

- `Anthropic\Aws\Client`, for Claude Platform on AWS, is in beta and requires `aws/aws-sdk-php`.
- `Anthropic\GoogleCloud\Client`, for Claude Models on Google Cloud (Anthropic managed), is in beta and requires `google/auth`.

Both packages are soft dependencies, so add the one that matches the client you use:

```bash
composer require "aws/aws-sdk-php"   # for Anthropic\Aws\Client
composer require "google/auth"       # for Anthropic\GoogleCloud\Client
```

The SDK's other platform clients, `Anthropic\Vertex\Client`, `Anthropic\Bedrock\MantleClient`, `Anthropic\Bedrock\Client` and `Anthropic\Foundry\Client`, are listed without a beta label.